**Update Bundle Plugins and running sessions**

Update Bundle Plugins changes a Claude Tag Bundle's plugin list for sessions that start after the update. A session that continues running is treated differently: it doesn't gain a plugin that the update added, and it might keep one that the update removed. The request is part of the Claude Tag API, currently a beta that is available to Claude Enterprise organizations only.